**Q: Doesn't Claude Code need me to prompt it at every step, like other coding assistants?**

Anthropic says otherwise. Its October 2025 article "Fix software bugs faster with Claude" contrasts Claude Code, its command line tool for agentic coding, with traditional assistants that wait for the next instruction. As the article describes it, Claude Code works autonomously through multi-step debugging workflows: it reads error traces, analyzes code across files, runs diagnostic tests and implements fixes while the developer focuses on other tasks. For that reason Anthropic recommends it for bugs that span an entire codebase. One default still involves the developer: Claude Code requests permission before modifying files.